**Upload errors** for custom skills in Claude, which are uploaded as a skill folder packaged in a ZIP file, commonly have one of four causes:

- The ZIP file exceeds size limits.
- The skill folder's name doesn't match the skill name.
- The required `skill.md` file is missing.
- The skill name or description contains invalid characters.